**Q: My peer groups range from software to heavy industry. Beyond revenue and margins, what extra operating metrics does the comps-analysis skill suggest, and when?**

The comps-analysis skill in Anthropic's anthropics/financial-services repository lists optional additions to choose by industry or purpose:

- **Quarterly and LTM (last twelve months) figures:** include both if seasonality matters.
- **Free Cash Flow (FCF):** for capital-intensive or SaaS businesses.
- **FCF Margin:** FCF divided by revenue, for cash generation efficiency.
- **Net Income:** for mature, profitable companies.
- **Operating Income:** for businesses with varying D&A (depreciation and amortization).
- **CapEx metrics:** for asset-heavy industries.
- **Rule of 40:** specifically for SaaS, growth % plus margin %.
- **FCF Conversion:** an advanced metric for quality of earnings analysis.

A SaaS group could therefore add Free Cash Flow and Rule of 40, while an asset-heavy group could add CapEx metrics.